**Q: I'm new to TestDino and curious what actually happens, start to finish, when I ask Claude for a TestDino audit of my Playwright tests. Could you walk me through it?**

The TestDino plugin's `testdino-audit` skill lays out a preferred flow of five steps, using tools from the TestDino MCP server:

1. Call the `health` tool if the `projectId` is not known.
2. Fetch the audit context, which is a read-only step.
3. Review the local Playwright target using that context, and write the findings to a local markdown file.
4. Submit the completed report, made up of a score and a markdown report.
5. Browse or retrieve audits that were submitted earlier.

The first step is conditional, so it applies only while the `projectId` is unknown.